A tutoring company's developer, Kenji, built a page where students test their camera and microphone before a lesson. For one student the request for access comes back with an error, and the test gets no stream to work with.

His page uses the Zoom Probe SDK for its diagnostics. The troubleshooting guide in the Zoom plugin (partner-built, in Anthropic's knowledge-work-plugins repository) covers both symptoms together and says to check these things:

- The page runs in an HTTPS/secure context.
- It is not in an insecure context, meaning `http://`, mixed content, or a blocked iframe permissions policy.
- Browser-level camera and mic permissions are granted.
- The device is not locked by another app.

Kenji can verify the first two from how the page is served and embedded. For the last two he asks the student to look at the browser's permissions and at whether another app is holding the camera or microphone.